The values in `filter[]` on `GET /v1/organizations/analytics/projects` (the Claude API's beta Get Project Usage endpoint, Claude Enterprise, `read:analytics` scope) have a set form per dimension. `project_id` takes a tagged project id (`chan_...`) and `user_id` a tagged user id (`user_...`). `rbac_group_id` takes either the tagged id (`rbac_group_...`), as emitted in responses and by the spend-limits API, or a bare group UUID. A group filter matches users who held that group at any point during each covered UTC day, called time-of-usage attribution.

```
filter[]=project_id:chan_...
filter[]=user_id:user_...
filter[]=rbac_group_id:rbac_group_...
```